**The verdict for `orders` and `shipping`**

The `orders` and `shipping` subagents of the Tamberwick Home support desk received a merge verdict from the audit in the example run of Anthropic's `anthropics/single-agent-loop-kit`. The plan's worklist carries out that merge as one fold of the pair straight into the main agent, and the plan's default order places it ahead of the returns fold. The runbook asks for returns first instead, because it is the smallest change to watch.